**Q: I used Dispatch in Claude Cowork quite a bit, messaging Claude from my phone so it would work on my computer. Now that it's retired, I figure my Dispatch memory just carries over automatically to wherever I work next. Right?**

That assumption is mistaken. Your Dispatch memory doesn't move unless you choose to move it, so the retirement of this limited beta feature doesn't carry it over for you. Moving it is your decision, and the same rule applies to your Dispatch chats.

To find out how to keep your Dispatch memory, open "What happened to Dispatch in Claude Cowork" at https://support.claude.com/en/articles/13947068. That support article also covers where to work next.